**output-patterns.md (skill-creator reference, anthropics/financial-services)**

`output-patterns.md` is a reference file of the skill-creator skill, which sits in the financial-analysis vertical plugin of Anthropic's GitHub repository anthropics/financial-services. Its full path is `plugins/vertical-plugins/financial-analysis/skills/skill-creator/references/output-patterns.md`. The file describes two patterns to use when a skill needs to produce consistent, high-quality output. One is the Template Pattern, which supplies a template for the output format. The other is the Examples Pattern, which supplies input/output pairs.